It is mid-afternoon, and Amara, who coordinates releases for a nonprofit's volunteer developers, does not want to wait until morning to learn whether her new summary agent is configured correctly.

The Daily brief quickstart in anthropics/claude-quickstarts includes a script for this. `scripts/run.sh` starts a run immediately, waits for it, and prints three things: the agent's last message, any source it could not read, and the run record it wrote. That output lets Amara check the result before relying on it.

Setup leaves the weekday schedule paused. Once a run looks right, she turns it on with the `ant` CLI, using the deployment ID beginning with `depl_` that setup printed:

```bash
ant beta:deployments unpause --deployment-id <the depl_ id setup printed>
```